**Code review: a multi-turn helper for the Messages API (Python SDK)**

The submitted code continues a conversation with Claude Opus 5.6:

```python
client = anthropic.Anthropic()
first = client.messages.create(
    model="claude-opus-5-6",
    max_tokens=1024,
    messages=[{"role": "user", "content": "Hello, Claude"}],
)
second = client.messages.create(
    model="claude-opus-5-6",
    max_tokens=1024,
    temperature=0.5,
    messages=[{"role": "user", "content": "Can you describe LLMs to me?"}],
)
```

**Comment 1: the history is missing.** The second call sends only the new question. By default the Messages API keeps no state between calls, so the whole history has to travel with each request. Build the second list from the first `user` message, an `assistant` message holding the first response's `content`, and then the new `user` message.

**Comment 2: return the content whole.** When you add that `assistant` message, do not reduce it to its text. A response's `content` may include `thinking` and `tool_use` blocks. It should stay unchanged, and during tool use the API needs those blocks back as they came. A request's `content` accepts an array of blocks as well as a string, so the response's array fits without flattening.

**Comment 3: remove `temperature`.** From API version `2026-10-21` onward, a request containing `temperature`, `top_p` or `top_k` gets a 400 error whichever model it targets. On earlier versions the same error can come from Claude 4.7 and later models, and from Claude Mythos Preview. Steer Claude through the wording of the prompt.